Suppose a Slack thread with Claude is underway with full access and the channel's first guest joins. What happens next depends on who writes first. A workspace member's message restarts the conversation, now with channel-only access. A guest's message, if it comes ahead of any member's, receives the notice Claude posts under the **Restrict** value. Either way the earlier full access isn't carried forward. Claude Tag's **New** version handles existing threads this way when **How should Claude work in channels with guests** is **Channel only**.